**Private MCP server, no tunnel. Can a Claude managed agent still use it?**

Yes. With a self-hosted sandbox in Claude Managed Agents (beta), skip the MCP connector and move the client role to your worker, the process that runs tools inside your sandbox. The worker connects to the MCP (Model Context Protocol) server over your own network, and you declare each of the server's tools on the agent as a custom tool, meaning a tool that your own code runs.

Nothing outside your network has to connect in to the MCP server. That differs from the connector, which connects from Anthropic's side and so needs an HTTP endpoint that Anthropic can reach, directly or by way of an MCP tunnel.